# Briefing: Video Channels in Windsor.ai for Social Media

**Subject.** This briefing covers what Windsor.ai for Social Media, a connector in the Claude marketplace, offers a team that runs YouTube and TikTok accounts and posts Reels on Instagram.

**YouTube.** The reports cover views, watch time, subscribers, traffic sources, search terms, retention and comments. Among the changes, the connector can upload videos and edit titles, descriptions, tags and privacy. It can add videos to playlists or remove them, and it can reply to and moderate comments.

**TikTok.** Available figures are views, likes, comments, shares and follower changes. The listed changes all concern comments: replying, hiding and unhiding, plus deleting the account's own comments and replies. Video upload is named for YouTube but does not appear among the TikTok changes in the connector's listing.

**Instagram.** Reporting includes followers, reach, views and interactions, along with Reels average watch time and skip rate.

**Points for planning.**

- Views can be requested on all three platforms.
- Time spent watching appears as watch time on YouTube and as Reels average watch time on Instagram. The TikTok report list has no such measure.
- Traffic sources, search terms and retention are listed under YouTube.
- Audience size is tracked as subscribers on YouTube, followers on Instagram and follower changes on TikTok.
- Comment counts and comment handling are both available on YouTube and TikTok.